`client.Organization.Workspaces.New` and `client.Organization.Workspaces.Get` are two workspace methods in the Anthropic Go SDK (anthropic-sdk-go). `New` creates a workspace. It takes a context and an `anthropic.OrganizationWorkspaceNewParams` body, and sends POST /v1/organizations/workspaces. `Get` retrieves one workspace. It takes a context and a `workspaceID` string, and sends GET /v1/organizations/workspaces/{workspace_id}. Each of them returns `(*anthropic.Workspace, error)`.

```go
client.Organization.Workspaces.New(ctx context.Context, body anthropic.OrganizationWorkspaceNewParams) (*anthropic.Workspace, error)
client.Organization.Workspaces.Get(ctx context.Context, workspaceID string) (*anthropic.Workspace, error)
```